**My parser treats `model` as a plain string, the model name. Will that hold for the agent that comes back from an archive call?**

It won't match the sample. In the example 200 response of the beta Archive Agent endpoint for Managed Agents (`POST /v1/agents/{agent_id}/archive` in the Claude API), `model` is an object. The model name sits in `model.id`, next to `effort`, `inference_geo` and `speed`:

```json
"model": {
  "id": "claude-opus-5-5",
  "effort": {
    "type": "low"
  },
  "inference_geo": "inference_geo",
  "speed": "standard"
}
```

The `effort` value is itself an object with a `type` key. A separate top-level field, `execution_identity`, is an object as well, and in that sample it reads `{"type": "service_account"}`.